**Three reasons a current result has no matching event**

When current Security posture results show something that your stored events do not explain, there are three possible causes: the activity has not been delivered yet, the attestation predates the first activity for that security control, or, rarely, the change never generated an activity. These are properties of the Compliance API's Activity Feed, which can deliver late and does not record every change. The gap also runs the other way, since the Security posture endpoint retains no history and can lack a change that the feed recorded.